**Q: If my translation run in the Claude Code Migration Kit dies halfway, I believe I can rerun it and it picks up where it left off. True?**

A: True, and it follows from how the queue is defined. In `prompts/04-translation-kickoff.md`, the work queue is every entry in `migration/manifest.tsv` that has no translated file on disk yet. The manifest maps source paths to target paths, so an entry drops out of the queue once its translated file exists. The prompt's phrase for the result is that "reruns resume for free." It also tells Claude to use a workflow and to work down the queue in batches. The batch size is a placeholder, written `[100]`, that you fill in.